If a credential from your customer-serving organization can already call the Claude Messages API, it can also send user profile IDs, which attribute requests to end customers. The code that creates and manages those user profiles has stricter requirements, though an Admin API key isn't among them. It uses an access token for the organization that serves your end customers, since that is where user profiles are created. The token can come from a source such as Workload Identity Federation, needs the developer role or higher, and must carry the `workspace:developer` scope.